Citations are the job of a fact-checking agent at a history magazine: it searches the web and opens pages to confirm dates. The editor-turned-developer tightens the firewall around the office server that runs the agent's shell commands, expecting the lookups to narrow too. They carry on as before.

The firewall sits in the wrong place for these tools. In Claude Managed Agents (beta), web search and web fetch execute on Anthropic's side, outside the sandbox, the isolated workspace where commands and file work happen. That is true for a self-hosted sandbox on the magazine's server and equally for a cloud environment that Anthropic hosts. The office network policy governs the bash and file tools on the worker. To narrow the lookups, the developer restricts the web search and web fetch domains instead.